Kenji runs online seminars for a trade association. The events staff form one group in Zoom, and he wants a script to change how that group's webinar sign-up is configured. He is unsure whether this belongs with the group's ordinary options or somewhere else.

The Zoom Users API splits group configuration over three paths, as listed by the Zoom plugin in Anthropic's knowledge-work-plugins repository. Each is read with GET and updated with PATCH. `/groups/{groupId}/settings` holds a group's settings, `/groups/{groupId}/lock_settings` holds its locked settings, and `/groups/{groupId}/settings/registration` holds its webinar registration settings. The third path is the one Kenji needs:

```
GET   /groups/{groupId}/settings/registration
PATCH /groups/{groupId}/settings/registration
```

Their operation IDs are `groupSettingsRegistration` and `groupSettingsRegistrationUpdate`. The locked settings pair is `getGroupLockSettings` and `groupLockedSettings`.